**Narrow before broad when catching Claude API errors**

If a Ruby handler for spend-cap errors never runs, check which clause sits above it. In the Claude API SDKs for Ruby, Java and PHP, catching a class takes in all of its subclasses, so a broad clause placed early claims errors meant for a later one. The 429 class shows this: Ruby's `RateLimitError` absorbs `EnforcedSpendLimitReachedError`, while `RateLimitException` absorbs `EnforcedSpendLimitReachedException` in Java and PHP.

```ruby
begin
  # Claude API call
rescue Anthropic::EnforcedSpendLimitReachedError => e
  # narrower class first
rescue Anthropic::Errors::RateLimitError => e
  # remaining 429s
end
```